`defaultConfig.permissionPolicy`, `mcpServerName` and `mcpServers` are the Java and PHP SDK names for three Claude Managed Agents (beta) fields. `defaultConfig.permissionPolicy` sets the permission policy for a toolset's tools. `mcpServers` is the array of MCP servers, and `mcpServerName` on an `mcp_toolset` entry must match the `name` of a server in that array. In Python, the same fields are written `default_config.permission_policy`, `mcp_servers` and `mcp_server_name`.